A workplace-analytics developer at a travel company measures how often employees talk to Claude in cloud Cowork sessions and in Slack. His script counts every `user` message as one human request, and treats each transcript as the complete input that Claude saw.

Neither assumption is safe with the Compliance API's remote session endpoints, which return Claude Enterprise sessions in the cloud, including Cowork and, in beta, Claude Tag sessions started in Slack. Not every `user` message in a remote transcript is from a person, so his count can overstate human activity. Remote transcripts also do not include every message that Claude received, so a response may rest on input that the transcript does not show.

His report should label the figure as `user` messages, not employee requests, and his viewer should avoid presenting a remote transcript as Claude's full input.